**Q: One of our Claude API telemetry destinations is disabled. I believe I can still run a test against it without turning it back on or disturbing its recorded health. Am I right, and can I retry the test straight away?**

You are right about the first part. A disabled destination can be tested with `POST /v1/organizations/telemetry_destinations/{destination_id}/test`, and a test leaves the destination's configuration, `state` and `delivery_health` (its most recent recorded delivery results) unchanged.

Retrying immediately is a different matter. Wait 10 seconds between tests of one destination, because a request that comes sooner may be answered with status 429.